**Q: I only have CUSIPs for my bonds. Can LSEG's `bond_price` tool take those, and can I test a different yield?**

Yes to both. The `bond_price` tool on LSEG's LFA MCP Server, which the LSEG Financial Analytics Plugin connects to, accepts four kinds of identifier: ISIN, RIC, CUSIP or AssetId. It calculates the bond's pricing, valuation and analytics, and its results include yield, duration, convexity, DV01 and accrued interest. For what-if scenarios, the tool supports overrides on either price or yield, so you can supply your own yield for a bond and get the calculation on that basis.